**Rows above the Claude Code prompt share one set of limits**

Each Claude Code mod that draws above the prompt has its own row, but all those rows count against the limits of a single tree. Large drawings from several mods can therefore exceed a limit together and leave your row missing. The remedy is smaller trees, whether in your own mod or, by request to their authors, in the others. To verify that this is the cause, write a debug log with `claude --debug` and search it for:

```text
past the limits of the band
```